**My MCP tool kicks off one big 12-minute install with no steps to report on. How do I keep Claude Code from cutting it off?**

Report progress while you wait. Claude Code ends a tool call that goes too long without a progress update, so start the work, poll it in a loop, and send the elapsed seconds each time. With the MCP Python SDK, the tool must be `async def` and take a `ctx: Context` parameter:

```python
import asyncio

# Inside install_on_tablets:
await start_install(version)  # start the installation
seconds = 0
while not await install_finished():  # check whether it's done
    await asyncio.sleep(30)  # wait 30 seconds
    seconds += 30
    await ctx.report_progress(seconds)  # send a progress update
```

`start_install` and `install_finished` stand for your own functions. The number rises on every pass, as `report_progress` requires. Also set a maximum time to wait, or a job that never finishes could keep Claude Code waiting for hours.